Rebuilding a limited partner's capital account in order to test that LP's statement calls for four kinds of input: waterfall outputs, totals for fees and expenses, the components of fund-level P&L (profit and loss), and the LP's commitment percentage. All four are to be drawn from the fund's NAV pack, where NAV means net asset value. Claude receives this instruction from the `nav-tieout` skill, which is part of the statement-auditor agent plugin in the GitHub repository anthropics/financial-services, published by Anthropic.